**Why Bash commands still reach any host**

If Bash commands in terminal Claude Code can contact every host even though an administrator configured egress limits, the contents of **Allowed egress hosts** in the Enterprise Admin Console are worth checking. A `*` entry makes the list ineffective in the terminal. Object entries, including **Package managers** and **Public web pages (web fetch)**, don't count there either, so a list made up only of such entries never switches the sandbox on. The field is on the **Capabilities** page under **Organization settings > Desktop 3P**.